`schema_enforcement_failed` never appeared on Claude Opus 5.5, 5, 4.8, 4.7, 4.6, 4.5 or 4.1, or on Claude Sonnet 5.5 or 5. Code from those models that uses structured outputs or strict tool use can first meet it on Claude Opus 5.6, when a response doesn't match the schema (Amazon Bedrock returns an error instead). The preparation is to move to the latest SDK version and check the stop reason first. A JSON output is used only at `end_turn`, and tool calls are run only at `tool_use`.